**Field-value lookup: what a plugin security job does with each reading**

Use this table when classifying plugins returned by the Plugins API, which is limited to Claude Enterprise organizations. `reach` summarizes how far a version extends on members' machines and beyond, and `content_scan` holds its scan result.

| Reading | Baseline job | Note |
| --- | --- | --- |
| `reach` is `remote` | Flag | A declared MCP server or CLI is an example. |
| `assessment` is `fail` or `unknown` | Flag | |
| `assessment` is `warn` | Flag | It can be a failed scan allowed in claude.ai. Omit it only if you accept all of those. |
| `status` is `errored` | Flag | There is no `assessment`. A `null` `reason` persists while the compliance configuration that prevented the scan is in place, so the flag recurs on every run. |
| `reach` is `privileged`, `null` or a value added later | Optional | One stricter test covers these: anything other than `contained`. `null` means unclassified. |
| `content_scan` or its `assessment` is `null` | Optional | No completed scan is reported. With content scanning off, this can flag every plugin. |

Three cautions apply to the table.

First, `reach` is a stored value, and for an older version it can understate the truth.

Second, both fields describe the served version. If `latest_version_id` and `served_version_id` differ, list the plugin's versions and test the newer one. Download it when it matches, using its own ID in `GET /v1/organizations/plugins/{plugin_id}/versions/{version}/content`.

Third, `scan_unavailable` is judged by its spread. When every scanned plugin in a response reads that way, results might be unavailable, so skip their `content_scan` tests for the run and record no scan change. Flag a plugin that reads so while others do not, or across several consecutive runs.